**We listed ../shared under additionalDirectories. Claude Code edits the files there without trouble, but it seems to ignore that package's CLAUDE.md and skills. Is this a bug?**

That behavior is expected. A directory added through Claude Code's `additionalDirectories` setting becomes readable and editable, but its CLAUDE.md and `.claude/rules/` files do not load. Setting the `CLAUDE_CODE_ADDITIONAL_DIRECTORIES_CLAUDE_MD` environment variable won't change this, since it has no effect on directories listed in that setting.

Skills follow a different rule. They load from such a directory only when you put the setting in `.claude/settings.local.json` and run Claude Code v2.1.349 or later. If your entry is in the committed `.claude/settings.json`, that condition isn't met. Move the entry to the local file, or add the directory with `--add-dir`, which loads its skills.